A consultant must explain to a client's board how their crypto transactions get sorted into ledger accounts, and a flat list of mappings tells the directors little. He needs a structure to present.

The `tres-erp-rule-suggestions` skill in the TRES Finance plugin for Claude Code describes Tres Finance ERP rules as five layers:

- **Default layer** (`type: "DEFAULT"`): the catch-all fallback for all account fields.
- **Inventory layer**: per-asset or per-wallet rules setting `inventory_account`.
- **Behavioral layer**: tag rules that set income or expense based on transaction type.
- **Fee/Gain-Loss layer**: rules that set fee, gain and loss accounts.
- **Override layer**: narrow rules on specific combinations for edge cases.

Layering works because a transaction can match several rules, with the engine accumulating accounts from all of them and more specific rules winning for the same field. The consultant can sort each rule into its layer.